An engineer is writing a chat-ops bot that answers one question for administrators: is single sign-on turned on for this business unit's Claude organization? She tries appending a control name to the URL and drafts a loop to follow pages.

Neither step is needed with the Compliance API's Security posture results endpoint, which reports how an organization's security controls currently evaluate. There is one request shape:

```
GET /v1/compliance/organizations/{organization_id}/security_posture
```

Each call reads exactly one organization, and the response is not paginated, so the loop can go. The endpoint also has no subresources, which means there is no path for a single control and none for a summary. Her bot should fetch the full response, find the entry in `controls` whose `id` is `sso_enabled`, and compute any totals itself. Checking three organizations takes three calls.